**One-turn effort doesn't persist on the fallback model**

Claude Code normally keeps the flagged request's effort level when a safety flag moves the session to a fallback model. An exception covers effort that was set for one turn alone: it holds for the flagged turn, and the following turns take whatever level the effort resolution order assigns to the fallback model. The two sources of such one-turn effort are a skill's `effort` frontmatter and `ultrathink`.